**`ant apply` and the recommended split of work in Managed Agents**

`ant apply` syncs agent and environment definitions that a team keeps as version-controlled files. It is the center of the recommended workflow for Claude Managed Agents. The `ant` CLI owns the control plane, which means creating and updating those resources. Application code owns the data plane, which means starting sessions with the stored agent ID. In a Ruby application, the data plane call is `client.beta.sessions.create`.

```bash
ant apply
```